**Q: Quickest way to get sandboxes back on Kubernetes after a self-hosted Claude Managed Agents restore: scale the dispatcher up, or `helm rollback`?**

Neither. Start your workers, then run `helm upgrade` on each release of the sandbox chart, which starts its dispatcher and applies the temporary workspace retention value of `0` (`dispatcher.retentionDays`) that protects idle sessions' `/workspace`. Don't scale the dispatcher up first, and avoid `helm rollback`, which can raise the value again. If the upgrade stops on a conflict over `.spec.replicas` alone, rerun it with `--force-conflicts`.

Docker Compose has a similar trap: `docker compose start` keeps the old `CMA_SANDBOX_WORKSPACE_KEEP`. From the terminal where you started the servers, run:

```
docker compose up --build -d
```